**Q: How should objectives and endpoints be laid out in the FDA protocol template from Anthropic's clinical-trial-protocol skill? Paragraphs or something else?**

Use a table. Section 3, Objectives and Endpoints, of the template in the anthropics/healthcare repository calls for the study objectives, the endpoints and a justification for selecting those endpoints, in table format. The template's own table has three columns headed OBJECTIVES, ENDPOINTS and JUSTIFICATION FOR ENDPOINTS, with rows grouped under labels such as Primary and Secondary. Its purpose is to show clearly how the selected primary and secondary endpoints link to achieving the primary and secondary objectives, and to explain why each endpoint was chosen.